The hosting option of a Claude deployment in Microsoft Foundry decides whose infrastructure performs inference. It takes one of two values. Hosted on Azure places the service on Azure infrastructure, and Hosted on Anthropic places it on Anthropic infrastructure. Anthropic operates the service in either case, so the names describe the location of the hardware rather than the operator. You select the option while configuring the deployment.